**Does the browser tool in Anthropic's browser-use-demo still accept coordinates, or is it element references only? And can it take screenshots?**

It accepts both kinds of targeting, and it does take screenshots. The custom browser tool in the `browser-use-demo` quickstart, part of Anthropic's `claude-quickstarts` repository, lets Claude interact with an element through either a ref parameter (an identifier for that page element) or a coordinate parameter. For visual capture, the tool takes screenshots and can also capture zoomed regions of a page. Two related features help Claude get around long pages: scrolling can go to a specific element or in a specific direction, and page search finds text on a page and highlights it.